**61% cheaper, with a caveat on quality**

Inside the 2-point tolerance by 0.14 of a task, yet under its own floor of 43 passes out of 57: that is how a 61% cost reduction on tau2-bench retail was confirmed. The winning setup, Claude Sonnet 5 at `low` effort plus a prompt edit that left cost unchanged, passed 74.3% at $0.055 USD a task. The baseline, Claude Opus 5 at default effort, had passed 76.0% at $0.142 USD. Prompt caching was on throughout. Anthropic obtained this result on September 6, 2026, from its first search with the Claude API skill's `hillclimb` command.